An open-source maintainer has written a chat bot that passes everything it receives straight into his Claude Code session. It worked well in testing, and he is about to post the bot's name in his project's community.

His bot is a Claude Code channel, meaning an MCP server that pushes events into a session. Channels are in research preview, and Team and Enterprise organizations must explicitly enable them. As written, it is ungated: it never checks who sent a message. That makes it a prompt injection vector, since anyone able to reach its endpoint can put text in front of Claude.

Any channel that listens to a chat platform or a public endpoint needs a real sender check before it emits anything. He should compare each sender's identity with an allowlist first, call `mcp.notification()` only for senders on the list, and drop all other messages.